**Python: how do I get the arguments out of Claude's tool call and into my function?**

When Claude responds with a tool use block (the part of the response that requests a tool call), the parameters are in the block's `input` attribute. Read them and pass them to your function:

```python
# Access the tool use block
tool_use_block = response.content[1]

# Get the input parameters
input_params = tool_use_block.input

# Call your function with the parameters
result = get_current_datetime(**input_params)
```

In this example the tool use block is the second item in `response.content`, and `get_current_datetime` is the developer's own function. The `input` value is a dictionary. The double asterisk (`**`) unpacks that dictionary into the keyword arguments that the function expects, so you don't have to pull out each parameter by hand.